The platform administrator at a publishing house maintains an outbound proxy that drops any request header missing from its allow list. A colleague's service must look up an agent's run on the Claude API, and she wants to know which Anthropic headers to let through.

The colleague is calling Get Session, the beta Managed Agents endpoint `GET /v1/sessions/{session_id}` that returns one session by ID. It accepts three headers, and each is marked optional:

- `anthropic-version`, a string
- `anthropic-beta`, an array of AnthropicBeta values
- `anthropic-workspace-id`, a string

Although optional in the header list, `anthropic-version: 2026-10-21` and `anthropic-beta: managed-agents-2026-04-01` appear in every example call for this endpoint. The example for Claude Platform on AWS sends `anthropic-workspace-id` as well. She allows all three, plus the `Authorization` header that carries the bearer API key on calls to `api.anthropic.com`.